A library-management software company switched on the option to limit manual changes for Claude Tag, and its infrastructure lead told the team that Claude's GitHub access from Slack was now frozen at whatever the deployment script wrote. A week later, a repository that the script had never sent appeared in the write access list.

That outcome is expected. A Claude Tag Bundle, which gives Claude access to GitHub repositories wherever it is attached in Slack, has a write access list and a read-only list. Limiting manual changes doesn't lock either one. People can still edit them in claude.ai, and when a claude.ai edit and an API update conflict, the later change wins.

With the Claude Tag API (beta, Claude Enterprise organizations only), the script can call `retrieve` on the Bundle's repositories to see the current lists rather than trusting its last write.